**Worked example: a contract review session with LawVu and Claude**

Suppose a lawyer on a company's in-house team has added LawVu, a platform for corporate legal departments, to Claude from the Claude marketplace, and has also connected the company's CRM.

She begins by asking Claude, in ordinary language, to find a supplier contract. LawVu's listing says the connection supports natural-language search and retrieval of matters and contracts, and its tools include `get_contract`. She then asks for a status summary, another capability the listing names alongside reports.

A question comes up about how the team usually handles a clause. Claude can return an answer grounded in the team's internal legal knowledge base held in LawVu; the tool list includes `list_articles` and `get_article`.

Next she wants a report that sets LawVu contract data beside account information from the CRM. LawVu says its data can be combined in Claude with other connected systems, CRM or HR platforms among them, for cross-system reporting and analysis.

The session ends with write actions. She posts an update on the contract through `add_contract_status_message` (a mistaken one could be removed with `delete_contract_status_message`) and asks Claude to create a follow-up task, which maps to `create_task`. Had the work called for it, the same connection lets her create a new matter or intake request, or update a matter's status. For new agreements, the contract tools also include `create_contract`, `get_contract_creation_schema` and `join_contract`.

Three other tools in LawVu's list, `add_field_option`, `get_my_profile` and `explain_tool`, were not needed in this session.